**Q: I've got two separate goals for my agent. Can I set both as outcomes in one Claude Managed Agents session, or do I need two sessions?**

One session can handle both, in sequence. A session in the Managed Agents beta runs one outcome at a time, where an outcome is the loop in which a writer agent produces work, a grader checks it against your rubric, and the writer revises.

Outcomes can be chained. Once the first loop terminates, the session is conversational again, and the next `user.define_outcome` event starts a new outcome. To spot the end of a loop, read the `result` on `span.outcome_evaluation_end` events. The Claude Cookbook's Python example treats `satisfied`, `max_iterations_reached`, `failed` and `interrupted` as terminal.